**Linking a retry to the refusal that caused it**

How can an employee-handbook bot tell the Claude API that its second call is only a redo of a refused one? Its developer wants the redo on another model charged like an ordinary follow-up turn.

Fallback credit (beta, Messages API only) makes that link with a token. The refused response supplies it in `stop_details.fallback_credit_token`. The retry hands it back in the `fallback_credit_token` request parameter and is billed as if the fallback model had held the conversation from its first turn.

Both calls need the `fallback-credit-2026-07-01` beta. The retry has to repeat the same request, reach a permitted fallback model, and go out within 5 minutes. The token has a second use: when `fallback_has_prefill_claim` is `true`, it lets the fallback model complete an answer that the first model left partly written. Not every refusal provides a token.